**The DMCA notice we got has no perjury statement. So the host has to disregard it, correct?**

Not according to the takedown skill in Anthropic's claude-for-legal ip-legal plugin. Its respond mode does count that notice as defective: a notice is defective if it misses any §512(c)(3)(A) element, lacks the perjury statement, or is signed by someone without apparent authority. But the skill warns that the host may still act on a notice that is not properly compliant. What the defect changes is the balance between the parties. The sender's exposure under §512(f), the provision on knowing material misrepresentations, goes up, and your leverage as the recipient goes up as well.